**The work Claude completes before writing anything**

Before the first word of a reply is generated, Claude has already tokenized the prompt, built an embedding for every token, and added context drawn from nearby text. These three steps are performed on the input message, ahead of the fourth step, which produces output. They are known as preprocessing work. Prompt caching, a feature available when using Claude with Amazon Bedrock, targets exactly this input-side computation so that repeated content can skip it.